**Our deployment is paused and nobody admits to pausing it. How can I tell whether a person or the platform did it?**

Read `paused_reason`. A scheduled deployment in Claude Managed Agents (beta) that someone paused shows `{"type": "manual"}`. The platform also pauses deployments itself: when a trigger hits an unrecoverable session-creation error, it records a failed deployment run and pauses the schedule. In that case `paused_reason.error.type` mirrors the failed run's `error.type`. An agent that references an archived subagent produces `agent_archived_error`, and an archived environment or vault leads to the same failed run and pause. A failed run's `error` looks like this:

```json
{
  "type": "environment_archived_error",
  "message": "environment `env_01abc` is archived"
}
```